`invalid_grant` is the only hold reason that allows a hold to be lifted when a suspension ends, in the token refresh pattern for Linked billing (Claude Platform OAuth, beta). A hold marks a connection, the record tying a customer's Claude organization to one of your user profiles, whose refresh token must not be sent again. In Python, clear `on_hold` if `hold_reason` equals `invalid_grant`, and leave it set for any other value, such as `lost`. TypeScript, Java and PHP call these fields `onHold` and `holdReason`, while C# and Go use `OnHold` and `HoldReason`.